`claude-opus-4-5` is the alias for Claude Opus 4.5, whose full ID is `claude-opus-4-5-20251101`. The model has Deprecated status, with retirement set for Jan 22, 2027. That date applies on the Claude API, Claude Platform on AWS, Claude Models on Google Cloud (Anthropic managed) and Microsoft Foundry. Amazon Bedrock and Claude Models on Google Cloud (Google managed) run on their own schedules. The suggested replacement is `claude-opus-5-6`.